**My comment on Security Center was replaced by a non-Owner**

*I saved a comment with an attestation on the claude.ai Security posture page, and a coworker later swapped in different text. He isn't an Owner. How was that allowed?*

The **Can manage** setting permits it. A member whose custom role has **Can manage** in the **Security posture** row of its **Admin permissions** tab can replace and delete comments on the page, including comments that other members saved. Being the author doesn't reserve a comment for you.

**Can manage** also covers clearing an attestation, which deletes its comment, and that deletion cannot be undone. For a member who should read comments without changing them, use **Can view**, which lets the member only see the page.